**Release checklist for a chat feature built on the MCP connector**

Run through these items before shipping a Python chat feature whose tools live on a remote MCP server. The feature relies on the MCP connector, a beta part of the Messages API in which Anthropic opens the MCP connection server-side and Claude calls the remote tools directly.

1. **The call uses the beta namespace.** Requests go through `client.beta.messages.create(...)` and carry an MCP beta flag. The base flag is `mcp-client-2025-11-20`, written `betas=["mcp-client-2025-11-20"]` in Python. A Go port uses the typed constant `anthropic.AnthropicBetaMCPClient2025_11_20` and avoids the deprecated `...2025_04_04` constant.
2. **Both parameters are present.** A server declared in `mcp_servers` needs an `mcp_toolset` entry in `tools`. Leaving that entry out is rejected as a validation error.
3. **The names line up one to one.** Each `mcp_server_name` equals a `name` in `mcp_servers`, and exactly one toolset points at each server.

```python
mcp_servers=[{"type": "url", "url": "https://example/sse", "name": "example-mcp"}],
tools=[{"type": "mcp_toolset", "mcp_server_name": "example-mcp"}],
```

4. **A change in the server's tools has been planned for.** Claude Opus 5.6, Claude Sonnet 5.6, Claude Fable 5.2 and Claude Mythos 5.2 count such a change as an edit to the conversation history, and the request that follows can return a 400. A chat has many turns, so this item applies.
5. **The tool list is pinned where the platform allows it.** On the Claude API and Claude Models on Google Cloud (Anthropic managed), swap the flag from item 1 for `mcp-client-2026-09-15`. Confirm that every request sends it, including the first, and that assistant messages go back unchanged, with their `mcp_tool_listing` blocks intact. Other platforms do not offer this beta and need a different remedy.